**A comment on the page got no reply**

Someone sends a comment to Claude on a hosted status page and hears nothing back. The next step is to ask in the Slack thread. Delivery there does not depend on the page being watched, so the message gets through even if Claude has stopped watching it. From the link it posted earlier, Claude can resume work on the page. This is the recommended recovery for unanswered comments on pages published by Claude Tag.